**Two methods, same name**

*Confused by search results in my repo:* `openTelemetry(...)` shows up on two different builders in our Anthropic Java SDK code. Is one a leftover duplicate?

Neither is a leftover. The Java SDK accepts OpenTelemetry settings at two levels, and each level's builder has a method called `openTelemetry(...)`.

On the client builder, it takes `OpenTelemetryOptions`, which holds client-wide settings such as the tracer provider and the content mode. On `RequestOptions.builder()`, it takes `OpenTelemetryRequestOptions`, which carries the conversation ID for a single call.

```java
// Client-wide
var envOptions = OpenTelemetryOptions.fromEnv();
var client = AnthropicOkHttpClient.builder()
    .fromEnv()
    .openTelemetry(envOptions.toBuilder().tracerProvider(tracerProvider).build())
    .build();

// One call
var message = client.messages().create(params, RequestOptions.builder()
    .openTelemetry(OpenTelemetryRequestOptions.builder().conversationId("conv_42").build())
    .build());
```